How many views a location gets on Search and Maps, how many calls, direction requests, website clicks and bookings it receives, and which search keywords lead people to it are all Google Business Profile questions. Reviews, ratings and reply rates belong to the same picture. Reporting on all of these from Claude is one of the listed jobs of the Windsor.ai for Local Business plugin in the Claude marketplace.